**Q: What exactly does `MCP_DISCOVERY_CACHE=1` cache in Claude Code cloud sessions? I believed it covered all my MCP servers.**

It covers less than that now. The Claude Code 2.1.285 release (September 29, 2026) changed `MCP_DISCOVERY_CACHE=1` for cloud sessions so that it reuses your connectors' tool lists after a session restart. Other MCP servers are no longer cached, and they connect at startup.

Placement matters too. The behavior described applies when the variable is set in your cloud environment's variables rather than in a settings file:

```
MCP_DISCOVERY_CACHE=1
```

With it set there, expect connectors to reuse their tool lists after a restart while your remaining MCP servers connect when the session starts.